An editor at a regional food magazine is deciding whether an AI assistant could do more than read the magazine's WordPress site. She needs to know if it can add, change and remove material too.

The tool list of the WordPress plugin for Claude, on its Claude marketplace page, shows three families of content tools:

```
wpcom-content-items-create
wpcom-content-items-delete
wpcom-content-items-get
wpcom-content-items-list
wpcom-content-items-update
wpcom-content-terms-create
wpcom-content-terms-delete
wpcom-content-terms-get
wpcom-content-terms-list
wpcom-content-terms-update
wpcom-content-types-get
wpcom-content-types-list
```

Content items and content terms each have five operations: create, delete, get, list and update. Content types have two, get and list. So the plugin includes tools for writing and deleting as well as reading. The listing also says that users choose what the agent can do on each site and whether it asks before every change.